An ordinary text diff of two Claude API request bodies would flag reordered keys and moved `cache_control` markers, none of which matter for preserved thinking (the check on replayed `thinking` blocks in models such as Claude Fable 5.1). A more useful comparison takes each request and the next one, and skips what the API skips. The Python script `prefix_diff.py` does this for a capture file holding one conversation:

```text
python3 shared/preserved-thinking-migration/prefix_diff.py captures/conversation-0001.jsonl
```